Priya runs a small tutoring company, and her contractor has just told her that the video meetings in their Android app are "acting up." Before their call, she wants to know what kinds of trouble such an app tends to run into, so that she can ask which one applies.

The partner-built Zoom plugin for Claude, in the GitHub repository anthropics/knowledge-work-plugins, has a short list that fits. The plugin is meant for planning, building and debugging Zoom integrations. Its meeting-sdk skill includes a troubleshooting page titled "Android Common Issues," which covers four Zoom Meeting SDK problems:

1. Init succeeds, but the join fails immediately.
2. The integration works in the sample but fails in the app.
3. Custom UI instability.
4. Version drift breakage.

Each problem has three checks, so Priya can ask which symptom the contractor sees and which checks have been run.